**Q: The `SDKSystemMessage` type has an `effort` field, yet it's undefined every time I log it in my TypeScript app. Bug?**

No, that is the intended behavior. Claude Code fills in `effort` only on the init message it sends to Remote Control clients. It leaves the field out of the init message that your TypeScript Agent SDK application reads, so seeing `undefined` there is expected.

Where the field is set, it holds the effort level for the session's next turn: `"low"`, `"medium"`, `"high"`, `"xhigh"` or `"max"`. It is `null` when Claude Code sends no level. The field requires Agent SDK v0.3.234 or later, but upgrading won't make it appear on the init message your own application receives.